# Troubleshooting: `POST` requests fail after adding a Claude Tag allow entry

**Symptom.** Claude used to send `POST` requests to a host from a channel. Someone added an allow entry for that host to a Claude Tag Bundle through the beta Claude Tag API (Claude Enterprise organizations only), and now the `POST` requests are refused.

**Cause.** An allow entry is a domain entry that lets Claude reach named hosts, and by default it permits only `GET`, `HEAD`, and `OPTIONS` on port 443. Requests such as a `curl` command pass through Agent Proxy, Claude Tag's network layer, which lets through what an allow entry matches and refuses what a block entry matches.

Before the entry existed, nothing matched the `POST`, so Agent Proxy followed the network access setting of the channel's environment, the sandbox where Claude works. That setting allowed the host. The new entry names the host and allows only some methods. In that situation Agent Proxy refuses unmatched requests to the host and no longer defers to the environment. An entry limited to some paths has the same effect.

**Fix.** Name every method and port that must work in the entry's match fields. Created this way in Python, the entry includes `POST`:

```python
client = anthropic.Anthropic()

domain = client.beta.organization.claude_tag.bundles.domains.create(
    "capp_011CZkZjLP1cWxj5EtMmdgbq",
    match={
        "hosts": ["status.example.com"],
        "methods": ["GET", "HEAD", "OPTIONS", "POST"],
    },
    action={"type": "allow"},
)
```

**Related symptom.** Client certificates can also break when an allow entry is added for a host that the environment already allows. Both cases show an allow entry taking access away.